**Does the DevExpress Blazor Components plugin connect to anything external?**

It includes one listed item that does. Dxdocs, which appears among the contents of the DevExpress Blazor Components plugin in the Claude marketplace, connects to `api.devexpress.com`. Dxdocs ships alongside the plugin's skills, which include `devexpress-blazor-ai-chat`, `devexpress-blazor-charts`, `devexpress-blazor-combobox`, `devexpress-blazor-gauges`, `devexpress-blazor-grid` and `devexpress-blazor-pivot-table`. Those skills generate or build and configure DevExpress Blazor components, while Dxdocs is the entry described by its connection to that DevExpress host.